Arjun maintains a consulting firm's booking portal. Consultants' stored Zoom credentials go stale over time, and he doesn't want to repeat a renewal check inside every route that calls Zoom.

The partner-built Zoom plugin for Claude, in Anthropic's knowledge-work-plugins repository, puts this logic in middleware in its guide "Building a SaaS App with Zoom OAuth Integration":

```javascript
const zoomTokenMiddleware = async (req, res, next) => {
  const user = await db.users.findByPk(req.session.userId);
  
  if (isTokenExpired(user.token_expiry)) {
    const newTokens = await refreshToken(user.zoom_refresh_token);
    await updateUserTokens(user.id, newTokens);
    req.zoomToken = newTokens.access_token;
  } else {
    req.zoomToken = decrypt(user.zoom_access_token);
  }
  
  next();
};
```

`zoomTokenMiddleware` loads the session's user and checks `token_expiry`. If the token has expired, it refreshes with the stored refresh token, saves the new tokens, and sets `req.zoomToken` to the new access token. Otherwise it decrypts the stored access token into `req.zoomToken`. Arjun's routes can then read that one field either way.